A length limit error in Claude for Education appears when a prompt exceeds Claude's available context window, meaning the room that Claude has for material in the conversation. There are two ways to resolve it. The user can shorten the prompt or its attachments, or the user can start a new conversation. Either option addresses the error on a university-sponsored account.